**Q: How can I change Claude Code's effort for just this session?**

Three options last a single session:

- Launch with the `--effort` flag and a level name, as in `claude --effort high`.
- Press `Shift+Up` or `Shift+Down` in the prompt input to move to the next higher or lower level.
- In a Remote Control session, pick a level from the effort control on your phone or browser (v2.1.234 or later).

With a Claude subscription or Anthropic API key, the shortcuts need v2.1.311 or later in a session that fetches feature flags. Cloud providers need v2.1.354 or later, with Fable 5.1 or later or version 5.5 or later of Opus, Sonnet, or Haiku, and without `CLAUDE_CODE_DISABLE_EXPERIMENTAL_BETAS` set. A Claude apps gateway doesn't offer them.